**Questions and answers about working on forms with Form Creator**

Form Creator is a Claude marketplace plugin for Jotform forms. Four of its skills, the named parts that its listing describes, act on forms rather than on responses.

*What kinds of form can create-form build?*
Its description names a new form, a survey, a registration, an RSVP, a feedback form, an order form and a quiz.

*What can it start from?*
A description, an uploaded file or a web page can each serve as the input. An existing form can be the basis too, because create-form is also the skill that copies or imports one.

*Which skill changes a form that is already there?*
That is edit-form. It adds, removes or rewords questions and fields, and it changes a form's conditions, design, settings or notifications.

*Are uploaded files only for new forms?*
No. Both create-form and edit-form accept one: the first builds a new form from the file, and the second can change an existing form from it.

*How does a user find a form among the ones they have?*
The list-forms skill searches for or lists the user's forms by name, by topic or by date.

*How is display-form different?*
It shows one specific existing form so that the user can see it or try it. Finding or listing forms is outside its purpose and is left to list-forms. Sharing the form's link is outside its purpose as well.